# Code review: a Ruby stream handler under the resumption beta

**Context.** The change uses the Anthropic Ruby SDK. `stream` comes from `client.beta.messages.stream` with `resumption` enabled and the `resumption-2026-10-08` beta. `save_block` and `show_progress` are the application's own methods.

```ruby
stream.each do |event|
  case event
  when Anthropic::Streaming::InputJsonEvent
    show_progress(event.partial_json)
  when Anthropic::Streaming::ContentBlockStopEvent
    save_block(event.content_block)
  end
end
blocks = stream.accumulated_message.content
```

**Comment 1: a stop event may describe a cut-off block.** `ContentBlockStopEvent` normally signals that a full `ContentBlock` has accumulated in `event.content_block`. Under this beta, a response can stop in the middle of a block. The event for that block has `event.incomplete` set to `true`, and its content block is an `incomplete_*` type such as `incomplete_tool_use`. Please check the flag before saving.

**Comment 2: the last line misses that block.** `stream.accumulated_message` puts the cut-off block in `incomplete_content`, not in `content`.

**Comment 3: repeated output on resume.** When the turn is resumed, the response repeats the output of the interrupted block, and the events for it have `replayed` set to `true`. `stream.text` skips those, but this handler uses `stream.each`. `InputJsonEvent` delivers each JSON `content_block_delta` as `event.partial_json`, with the running total in `event.snapshot`, so the progress display should ignore replayed deltas that it has already shown.

**Suggested revision:**

```ruby
stream.each do |event|
  case event
  when Anthropic::Streaming::InputJsonEvent
    show_progress(event.partial_json) unless event.replayed
  when Anthropic::Streaming::ContentBlockStopEvent
    save_block(event.content_block) unless event.incomplete
  end
end
message = stream.accumulated_message
blocks = message.content
cut_off = message.incomplete_content
```